An HR onboarding bot works on turn three and fails on turn one. Its developer set `defer_loading: true` on each entry in `tools`, so that nothing is offered until the new hire names a department.

Claude Platform's Messages API rejects a request with a 400 error when all tools are deferred. The request is accepted only if two conditions both hold: it sends the `inline-tools-2026-09-15` beta header, and `messages` contains a `tool_addition` block, the system-message block that offers a tool mid-conversation. Turn three met both. Turn one had the header but no such block.

Even when the exception applies, the first tool defined by value (a `tool_addition` carrying a full `tool_definition`) costs one full cache miss. The simpler fix is to leave at least one tool non-deferred, and a tool search tool qualifies. Tool changes are in beta on supported models such as `claude-haiku-5-5`.